Metadata is the first level of progressive disclosure in Agent Skills, the scheme in which agents load more of a skill only as a task calls for it. This level consists of the `name` and `description` fields from the `SKILL.md` frontmatter and takes about 100 tokens. Agents load these two fields at startup for all skills.

```markdown
---
name: skill-name
description: A description of what this skill does and when to use it.
---
```